**Q: Am I right that `/ramp` and `/semester-handoff` in the Claude for Law School Clinics plugin are two halves of the same job?**

Yes. In Anthropic's legal-clinic plugin (repository anthropics/claude-for-legal), `/semester-handoff` is described as "the mirror of /ramp." Both address the turnover of students each semester, from opposite ends. `/ramp` onboards the new cohort, the group of students arriving at the clinic. `/semester-handoff` offboards the departing cohort by producing handoff memos that capture what the next student needs to know about every active case. The skill's own framing is that `/ramp` solves half the problem and `/semester-handoff` solves the other half.